# How to print a correct time from calendar data

The chain-seams guide in Anthropic's Small Business plugin (`shared/chain-seams.md`) supplies a time-zone procedure for Claude, noting that none of the plugin's skills has such a rule although briefs, invites and reminders all show times.

Its test case is a Portland business whose calendar gives conflicting signals on every event: an offset of -04:00 (Eastern), a per-event `timeZone` field reading America/Los_Angeles, and a default zone of America/New_York. An 11:00 in that payload is 08:00 in Portland, so printing the wall clock is three hours wrong, in the direction that makes the owner late.

1. **Fix the owner's zone.** Establish it once and remember it, asking if it is unknown. The calendar's default is not evidence, since it reflects the zone the account was created in rather than where the business is.
2. **Read the offset.** The offset in the timestamp is unambiguous and the wall-clock digits are not to be trusted. A `timeZone` label that contradicts the offset is an artifact and loses.
3. **Convert and label.** For anything outward-facing, or any meeting with attendees, give the time in the owner's zone and print the zone: "9:00am PT."
4. **Name disagreements.** Where signals conflict, tell the owner: "Your calendar stores these as Eastern but is labelled Pacific — I've read them as 8:00am Portland time. Worth a look." Checking a named contradiction takes ten seconds, and a silent guess costs a meeting.

The stakes depend on the action. A wrong hour in a summary is embarrassing, while the same error in an interview invitation from `hiring-screener` or call time blocked by `lead-triage` cannot be recovered. The guide says a candidate given the wrong interview hour is a candidate lost.